**Does orla-recipe-approval-matrix only look at who signs off on payments?**

Its scope is wider than sign-off. The orla-recipe-approval-matrix skill, part of the Orla Finance Ai Recipes plugin on the Claude marketplace, checks who in a company holds each of several powers:

- starting, sending and approving payments
- changing payees' bank details
- booking transactions
- managing the team

The skill also walks through the company's payment approval rules band by band, and it does so for each proposer, the person who puts a payment forward. Approval is therefore one item among the permissions it reviews, alongside who can alter where a payee's money goes and who can record transactions.